A timetable generator used by many schools records each shell command that Claude requests. When one administrator reports a garbled schedule from last week, the developer finds two gaps: the records scrolled past in a console and are gone, and they never said whose request caused which command.

The app implements the Claude API's bash tool (`bash_20250124`) in Python and sets up its audit log like this:

```python
logging.basicConfig(level=logging.INFO, format="%(asctime)s %(message)s")
```

With that setup, records go to `stderr` by default. Keeping them requires pointing them at a file or at the application's logging pipeline. Each record should also include whatever ties it to the request in the application, such as the end user and the `tool_use_id`, the identifier that links a `tool_result` to the `tool_use` block in which Claude requested the command.